**Scope of Agent SDK OpenTelemetry export**

OpenTelemetry export from the Claude Agent SDK exists to move data about agent runs into an observability backend. It is not the only route to usage numbers: token usage and cost can be read directly from the SDK response stream, which the guide "Track cost and usage" explains. Applications built on the Claude API or on Managed Agents have their own guide, titled "OpenTelemetry for the Claude API".